**Prompt caching in `$.model.complete`**

`$.model.complete` gained prompt caching in Claude Code 2.1.292 (October 6, 2026). The function is used by mods, the extensions that hook Claude Code events and call its `$` functions. With that release, `prompt` and `system` took blocks of text. Marking one block as shown below caches the request up to that block:

```
cache: true
```